Kenji, a backend developer, keeps running into his usage limits during long Claude Code sessions. His manager is ready to help and has begun buying him a second, bigger place on the company's Claude Team plan.

That purchase is probably unnecessary. Moving a member from a Standard seat to a Premium seat, which has higher usage limits, is a reassignment rather than a new purchase. An Admin or above goes to Organization settings > Members, finds Kenji, clicks the dropdown under Tier and selects "Premium."

An extra seat is needed only when the Premium allocation is full. If the plan includes Premium seats but all of them are assigned, a prompt to purchase an additional Premium seat appears at that point. Standard-to-Premium upgrades are prorated based on the billing cycle, and the price difference is charged immediately.